**My agent should reason carefully about each file it opens, but not wander through the entire repo. Which knob handles that?**

Use two settings, both in `output_config`. The effort parameter controls how deeply Claude reasons about each step, which is depth. A task budget controls how much total work Claude does across the agentic loop, which is breadth. They are complementary, so you can combine high effort with a moderate budget. In Python, for Claude Opus 5.6:

```python
output_config = {
    "effort": "high",
    "task_budget": {"type": "tokens", "total": 60000},
}
```

Task budgets are in beta on the Messages API and need the `task-budgets-2026-03-13` header and a supported model. The budget is advisory, so Claude might occasionally exceed it.